**Two Example Systems, Two Patterns: Security Alerts and Research Synthesis**

Anthropic pairs each pattern in its post "Multi-agent coordination patterns," published April 10, 2026, with an illustrative system. Setting two of them side by side shows how the shape of the work drives the choice.

The security operations example uses a message bus, a shared layer where agents publish and subscribe to events. A triage agent sorts incoming alerts by severity and type, sending high-severity network alerts to a network investigation agent and credential-related ones to an identity analysis agent. Enrichment requests from those investigators are fulfilled by a context-gathering agent, and a response coordination agent decides what action to take. Anthropic gives three reasons for the fit: events flow from one stage to the next, new agent types can be added as threat categories evolve, and agents can be developed and deployed independently. More generally, it recommends the message bus for event-driven pipelines whose workflow emerges from events instead of a predetermined sequence and whose agent ecosystem is likely to grow. The shared layer helps when rising agent counts make direct coordination hard to manage.

The research synthesis example uses shared state, a persistent store that every agent reads and writes. Separate agents cover academic literature, industry reports, patent filings and news coverage, and each one's findings may inform the others. Discoveries are written directly to the store, so the industry agent can see what the academic agent found right away, without a coordinator passing it along. Over time the store grows into an evolving knowledge base.

In the first system, work moves as discrete events through a pipeline. In the second, it accumulates in a store that agents return to repeatedly.